**Q: Fax, in 2026? Surely adding fax to a contracting agent can't have made much difference at Curative.**

It made a large difference, by Curative's account. The health insurer reported that a fax tool more than doubled the win rate of Gwen, its agent on Claude that negotiates contracts with healthcare providers. Many providers now handwrite on a printed fax and send it back the same way. CTO Isaac Turner explained it like this: "It's meeting people where they are. Yes, they have email, but really they're comfortable in fax." Curative lists this as one of its lessons from building agents that negotiate with people: reach them on the channel they use.